One row of the Claude API's effective spend limit report describes one member in one period. It says who the row concerns (`actor`), the effective limit (`amount`), the spend so far (`period_to_date_spend`), the billing currency for both (`currency`) and the daily, weekly or monthly window (`period`). It also carries `scope`, the scope the limit was inherited from (`source`), the limit's identifier (`spend_limit_id`) and any automatic raise (`auto_raise`). These nine fields make up each entry in `data` from the beta List Effective Spend Limits endpoint, `GET /v1/organizations/spend_limits/effective`, which supports Claude Enterprise organizations and not Claude Console ones.